**Q: I'm new to Claude Platform and keep running into "beta headers." What are they actually for?**

A beta header gives you access to something that hasn't yet joined the standard API. On Claude Platform, these headers open up experimental features and new model capabilities before they become part of the standard API.

Outcomes in Claude Managed Agents are a concrete case. With an outcome, you describe the end result you want and supply a rubric, and the agent iterates while a grader scores its work. That feature is in beta, and it requires the header `managed-agents-2026-04-01`. In the Python SDK, a call can pass the value through a `betas` list, as in this request for the files that a session produced:

```python
files = client.beta.files.list(scope_id=session.id, betas=["managed-agents-2026-04-01"])
```